An insurance claims assistant calls a policy lookup tool. Once the results come back, the backend inserts a system message holding the adjuster's verdict, such as "Approved for repair." Sometimes it inserts a note left by the previous shift instead. The developer is moving this Messages API code to Claude Opus 5.6.

Anthropic's migration checklist for Claude Opus 5.6 covers this pattern. If you send a decision or a handoff note in a system message that follows tool results, add an introductory line to it. The adjuster's verdict counts as a decision, and the shift note is a handoff note, so both messages need that line. A possible wording is "The adjuster has made the following decision on this claim," placed ahead of the verdict.

The step holds for every starting model, whether an earlier Opus model or Claude Sonnet 5 or later.